Get Invite, a beta organization endpoint of the Claude API, can be called from a shell with curl. The command below retrieves the organization invite whose ID is stored in the `INVITE_ID` variable. It sends the optional `anthropic-version` header and passes the API key from `ANTHROPIC_API_KEY`.

```bash
curl https://api.anthropic.com/v1/organizations/invites/$INVITE_ID \
    -H 'anthropic-version: 2026-10-21' \
    -H "Authorization: Bearer $ANTHROPIC_API_KEY"
```